**"Refusal responses now say why" (Claude changelog)**

"Refusal responses now say why" is an entry in Anthropic's Claude changelog, listed under the Safeguards feature, the Engineering department and the API account type. According to the entry, a refusal response from the Claude API, meaning the response sent back when Claude declines a request, returns two things: a category and an explanation. The stated purpose is routing. With both pieces of information, an application can handle each kind of refusal separately. The category and the explanation are found in the `stop_details` field on the response.